The component named ancestralfire, written in lowercase, is part of the AncestralFire genealogy plugin in the Claude marketplace. Its description in the listing covers "Anything about the person's own family, family history or genealogy." That includes their ancestors, grandparents, parents or relatives, as well as their family tree and how to start or grow one.